**I heard PwC's Claude Code training grew out of one partner's work. Is that right, and how big has it become?**

That is right. Ussama Baggili, the PwC partner who leads the firm's legacy and mainframe modernization practice, built systemized workflows in Claude Code, and those workflows spread into a firm-wide training initiative. Anthropic described him as one of the more active Claude Code users inside PwC. On scale, Anthropic's customer Q&A with Baggili said that a 30,000-person training rollout was underway across PwC. The figure refers to a rollout in progress when the Q&A was published, so it is not a count of people who had finished training.